**I want to switch off the option that lets my Claude Pro chats help improve the models. Is a "privacy rights request about training data" how I do that?**

No, those are two different things. A privacy rights request about Anthropic's training data deals with personal data that may appear in the material Anthropic uses to develop and train its AI models, such as data obtained from public websites. What you are describing is a change to your model improvement privacy settings, and Anthropic points Claude users to separate guidance for changing those. This applies to Anthropic's consumer products, such as Claude Free, Pro and Max, including Claude Code used from accounts on those plans.